**How to read an analysis.json from skill-creator**

These steps apply to the post-hoc analyzer's output in skill-creator, a plugin in anthropics/claude-plugins-official for creating, improving and measuring skills. The file describes a winning skill and a losing skill after a comparison.

1. **Find the file.** The analyzer's output sits in the grading directory, at `<grading-dir>/analysis.json`.

2. **Check the top level.** Six keys belong there: `transcript_insights`, `instruction_following`, `improvement_suggestions`, `comparison_summary`, `winner_strengths` and `loser_weaknesses`.

3. **See what each run did.** Under `transcript_insights`, two strings summarize the order of steps in the winning and losing runs. The schema sample writes them as arrow chains:

```json
"transcript_insights": {
  "winner_execution_pattern": "Read skill -> Followed 5-step process -> Used validation script",
  "loser_execution_pattern": "Read skill -> Unclear on approach -> Tried 3 different methods"
}
```

4. **Check how well each side obeyed its skill.** Open `instruction_following` and look at its `winner` and `loser` entries. Each pairs a number, `score`, with a list, `issues`. In the sample the winner scores 9 and skipped an optional logging step. The loser scores 6, and one of its issues is that it invented its own approach instead of following step 3.

5. **Collect the proposed edits.** Every object in the `improvement_suggestions` array has a `priority`, a `category`, a `suggestion` and an `expected_impact`. The sample entry has priority "high" and category "instructions". It proposes replacing the vague phrase 'process the document appropriately' with explicit steps, and its expected impact is "Would eliminate ambiguity that caused inconsistent behavior".